A nonprofit that needs a campaign planned for the team it actually has, drafts that sound like the organization, or a deck made from a report can hand those marketing tasks to ready-made skills. A second read ahead of sending material out is offered as well. According to Anthropic, these skills belong to the Claude for Nonprofits plugin.